An agent with a large tool catalog may need only a few tools at the start of a Claude API conversation. Load those few up front and cache them with a `cache_control` breakpoint. Let the model find the others through tool search when a task calls for them. Discovered definitions are added to the conversation history rather than the cached prefix, so each turn keeps the same prompt cache hit. The tools held back for discovery are the ones marked `defer_loading`.